**Worked example: a warning for `rm -rf` with hookify**

The `/hookify` command of the hookify plugin, published in Anthropic's claude-plugins-official repository, includes an example workflow. It starts with this request:

```
/hookify Don't use rm -rf without asking me first
```

The command file directs Claude to recognize that the user wants to prevent `rm -rf` commands and then to ask, "Should I block this command or just warn you?" The question reflects the two actions that a hookify rule can take: `warn`, which is the default, and `block`. In the example the user selects "Just warn", and the resulting file is `.claude/hookify.dangerous-rm.local.md`:

```markdown
---
name: warn-dangerous-rm
enabled: true
event: bash
pattern: rm\s+-rf
---

⚠️ **Dangerous rm command detected**

You requested to be warned before using rm -rf.
Please verify the path is correct.
```

No `action` field appears in the frontmatter, since a rule without one warns by default. Everything below the closing `---` is the warning message.

Nothing has to be restarted at this point. A new or changed hookify rule takes effect immediately, on the next tool use, and the command file advises testing a rule right after creating it. The example ends with the confirmation "Created hookify rule. It's active immediately - try triggering it!"

The regex can also be checked separately from the command line with this template, replacing `pattern` with `rm\s+-rf` and `test text` with a sample command:

```bash
python3 -c "import re; print(re.search(r'pattern', 'test text'))"
```